The Canva Connect API reference is a document inside the canva-creator skill, one of the skills in Anthropic's small-business plugin (repository anthropics/knowledge-work-plugins). It gives the API's base URL and says that requests authenticate with a Bearer token obtained through OAuth 2.0. It lists five scopes as needed, and marks the last one as Enterprise only.

```
Base URL: https://api.canva.com/rest/v1
Scopes:
  design:content:read
  design:content:write
  asset:read
  asset:write
  brandtemplate:content:read   (Enterprise only)
```